A sales enablement manager is writing a short guide for her team and needs to explain, in order, what happens after a rep asks Claude to get them ready for the week's customer meetings.

The weekly-prep-brief skill in the Common Room plugin (a partner-built plugin in the anthropics/knowledge-work-plugins repository) follows four steps:

1. Get the week's external meetings, either from a connected calendar or by asking the user.
2. Confirm the meeting list with the user.
3. Research each meeting.
4. Synthesize the weekly brief.

The order matters for her guide because confirmation comes before research. Reps should expect Claude to show the meetings and ask about missing or unwanted ones first. The final step produces one document sorted by meeting date and time.